**I want to use Atlas from Claude Code, but I haven't managed to get it set up. Does the Timebase Atlas plugin help with that part?**

Yes, that is what the `connect` component is for. As listed in the Timebase Atlas plugin on the Claude marketplace, `connect` links Claude Code to a Timebase Atlas MCP server, and it also fixes a connection that is not working. The listing says to use it when the user wants to add Atlas, set it up or sign in to it from Claude Code. That covers both a first-time setup and a connection that is broken. Other components of the plugin, such as `build-domain` and `builder`, do their writing through the Atlas MCP tools.